**Same organization, same control, same moment**

Linking a stored attestation activity to a Security posture result (Compliance API) means answering three questions. Is it the same moment? Parse both values as times: the newest `attested`, `changed`, or `renewed` activity's `created_at` should equal `attestation.attested_at` when the response shows the attestation. Is it the same control? Read `mdm_cowork_required_organization` as `mdm_chat_required_organization`, then match `control` to `controls[].id`. Is it the same organization? Skip the activity's `org_`-prefixed `organization_id` and use `organization_uuid` against the response's `organization_id`.